Two features share a codebase at a furniture-assembly help service. One answers with thinking active (Claude reasoning before it replies), and one runs without it. The developer wants a single knob for token spending and assumes any such knob only matters for the feature that thinks.

The effort parameter serves both. It applies to every output token, so it works with or without thinking. In the feature without thinking, effort still shapes the text, the tool calls and the function arguments. In the feature where thinking is active, the thinking tokens are affected as well.

On models where adaptive thinking is available, effort is also the recommended way to control how deeply Claude thinks. For Messages API calls, the developer sets `output_config.effort` on each request, for example `output_config={"effort": "medium"}` in Python.